A user OAuth token goes with Zoom's Team Chat API, while a bot token together with a `robot_jid` goes with Zoom's Chatbot API. That pairing is what a developer should check when a message is not being sent, by confirming that the integration is calling the right one of the two APIs. This advice comes from the partner-built Zoom plugin for Claude in the anthropics/knowledge-work-plugins GitHub repository, where the team-chat skill's "Message Issues" page lists it under the heading "Messages Not Sending".